# An annotated hillclimb v2 state object

The JavaScript below assembles the top level of `state.json`, the file from which the hillclimb renderer (in the Claude API skill's eval tooling) produces `report.html`. The variables `examples`, `contentSha` and `testScore` stand for values computed elsewhere, and the literal values are illustrative.

```js
const state = {
  schema: "hillclimb/v2",
  source: {
    path: "runs/triage",
    n_files: 42,
    content_sha: contentSha,
    generated_at: "2025-01-15T09:30:00Z",
  },
  metrics: [{ id: "correct", kind: "binary" }],
  variants: [{ id: "baseline" }, { id: "v1" }],
  examples,
  metrics_md: "**correct**: the ticket was routed to the right queue.",
  summary: { best_variant: "v1", headline_metric: "correct", test: testScore },
};
```

**`schema`.** The string `"hillclimb/v2"` identifies the format, which is JSON with `snake_case` names. Three arrays are required: `metrics`, `variants` and `examples`. The fields `source`, `perf_fields` (unused here), `metrics_md` and `summary` are optional.

**`source`.** These four values fill the grey header bar of the report. `path` is the data directory as a relative path, `n_files` is a number, `content_sha` is a sha256 over sorted (relpath, file-sha) pairs, and `generated_at` is an ISO 8601 string.

**`variants`.** Position matters, because arrays keep their order in this format. The baseline has to be the first element, which is why `"baseline"` comes before `"v1"`.

**`metrics_md`.** This single string holds the rubric as free text in markdown.

**`summary`.** Two of its fields are ids: `best_variant` holds a variant id and `headline_metric` holds a metric id. Here `"correct"` says which metric the `test` value was computed over, and would do the same for `val` and `train` if they were present. All three have the type `SplitScore`. The same metric titles the score-by-split chart, and `test` is the headline, drawn with CI (confidence interval) bars.